`Authorization` gets special handling in Claude Tag. When Claude's request matches a Bundle credential of type `bearer`, `basic`, `gcp_service_account_key` or `oauth2_jwt_bearer`, Claude Tag takes out any `Authorization` header that Claude sent. The removal doesn't depend on which header the credential uses, so it happens even when the credential authenticates with a different one. Those four types are the ones that can be added, updated and deleted through the Claude Tag API, a beta available only to Claude Enterprise organizations.